# Upgrade checklist: Claude Agent SDK for TypeScript, from before 0.3.309 to 0.3.319

Work through these items when moving an application across this range of releases.

- [ ] **Node.js version.** Release 0.3.311 changed the minimum supported Node.js from 18.0.0 to 18.14.0. Update any machine or image that runs an earlier 18.x.

- [ ] **Temp directory assumptions.** `extractFromBunfs()` extracts the embedded CLI. Release 0.3.309 moved its destination out of Claude Code's temp root and into a per-user temp directory called `claude-agent-sdk-<uid>`. On Windows the name is `claude-agent-sdk`. Update scripts that look in the old place. The function keeps an existing extracted file only if its bytes match the embedded binary, and otherwise replaces it.

- [ ] **Read tool output types.** `FileReadOutput` in `sdk-tools.d.ts` lost its `file_unchanged` variant in 0.3.317. Reading the same file again returns its content, so remove handling for the old variant.

- [ ] **Text decoding.** The same release added `lossy` to utf-8 answers from `readFile()`. A value of `true` means that bytes which are not valid UTF-8 were replaced during decoding, so the text differs from the file's bytes.

- [ ] **Session cleanup.** Since 0.3.319, `deleteSession()` rejects with `ENOTEMPTY` when it could not fully delete the session's folder. Make sure that every call handles a rejection.

- [ ] **Imports from the core entry point.** Release 0.3.314 made `prewarm()` available there. It is alpha.

```typescript
import { prewarm } from "@anthropic-ai/claude-agent-sdk/core";
```